**The creation response of a `wag` credential**

The response to creating a `wag` credential needs a look before you move on. In self-hosted Claude Managed Agents, `wag` is the vault credential type for workload authorization grants (beta). Compare the response with your request: any scope or tenant that you sent should be there. If one is missing or `null`, delete the credential and add it again, either with the HTTP request or with the `ant` CLI using the `--auth` flag.